**Why a resumed session can point at missing paths**

Suppose a Claude Code cloud session resumes and the absolute paths in the agent's notes, edits or tool calls lead to a directory that isn't there. In a self-hosted environment, where sessions run on runners you deploy (a public beta on Team and Enterprise plans), this happens when a runner died mid-session and the server handed the session to a differently configured runner. Each runner computes the checkout location from its own settings, so a mismatch moves the working directory. The two settings to compare between the runners are `--base-dir` and `--capacity`.